**Q: One streamed turn has two `fallback` blocks in it. Which one do I use to decide what goes back into the history?**

Use the last one. In the Claude API's server-side fallback beta, a `fallback` block marks a handover from a model that declined to the next model. Every block after the final handover is kept. Blocks ahead of it are sorted by type: keep `text` and the `fallback` blocks in place, keep `server_tool_use` only with its result, and drop `tool_use`, `thinking`, `redacted_thinking` and `connector_text`.

This sorting matters only after a refusal partway through a stream, which is when such blocks come before the marker. A request that enables Resumable Messages follows different rules for which blocks stay in `content`.